How much of a score change is luck? A developer at a real-estate agency wonders this after her Claude-powered listing writer goes from 70% to 78% passing on a new prompt. Her test has 25 property sheets, each run twice.

In an eval (example inputs run through the app and graded), a pass-rate has a noise floor, the size of movement that chance alone can produce. It is approximately:

```
noise floor ~ 1/sqrt(n·reps)
```

Here `n` counts the cases and `reps` counts the repetitions per case. For 25 cases × 2 reps, that is `1/sqrt(50)`, or about ±14 points. Her eight-point rise sits inside that band, so this eval can't distinguish it from noise.

Since only the product `n·reps` appears in the formula, raising either factor lowers the floor. A total of 200 runs brings it to about ±7 points.